A technology reporter is writing about the moments when startups decide to throw out a working product. She wants one case with a specific trigger and a founder's own words.

Genspark supplies it. In early 2025, co-founder and CTO Kay Zhu tried an agent loop, where the model picks each next step itself, at home with Claude Sonnet 3.7, the newest Claude release at the time. His earlier tests with other frontier models had failed for two years.

"To my surprise, it was very intelligent," Zhu said of Claude Sonnet 3.7. "It knew when to stop and knew which tools to call. When some tool returned an error message, it would know what alternative way to try."

According to Anthropic's customer story, that recovery behavior after errors was the missing piece, and Genspark rewrote its product around it.